**Q: Some rows in my Claude cost breakdown have no workspace ID at all. Is that a bug, and can I drop them?**

It is expected, and you should keep those rows. In `cost_report` results from the Usage & Cost Admin API, `workspace_id` is null for the default workspace. If you group by `workspace_id` to allocate spending across teams, dropping the null rows removes the default workspace's costs from your totals.

Python parses the JSON null as `None`, and `result.get("workspace_id", "")` still returns `None` when the key is present with a null value. To show a readable name in your report, substitute a label of your own, where `result` is one entry of a bucket's `results` list:

```python
workspace = result.get("workspace_id") or "default workspace"
```